A solo maintainer of an open-source image library keeps finding patterns in her code that could be carried into a new language in two or three reasonable ways. She wants each question settled once, before hundreds of files are translated inconsistently.

Jarred Sumner, co-founder of Bun and Member of Technical Staff at Anthropic, faced this when migrating Bun from Zig to Rust with Claude Code. According to Anthropic's July 16, 2026 article on large-scale code migrations, he created his rulebook, the document telling agents how to translate the code, by chatting with Claude and forming a policy for each area of ambiguity. He also used eight subagents specifically designed to review for 8 different categories of common failure modes. Those categories were based on his own intuition.